**Q: I run a small running club and know nothing about printing. Isn't a plugin like Merch Maker really meant for businesses that have designers on staff?**

It isn't limited to them. The Merch Maker listing on the Claude marketplace says the plugin is for people and teams who want branded merch without a design tool or a print vendor. It gives three examples of who that covers: a company ordering for staff, a club or event organiser, and someone making a gift. A club organiser like you is named outright. You tell Merch Maker what you need in the chat, such as shirts for your team, and it suggests products and prepares priced design options.